Sixteen services appear under the heading "Answers from your own data" in one Claude marketplace listing. Seven sit outside the list of ad platforms: WordPress, YouTube, Google Merchant Center, Google Business Profile, Google Tag Manager, Google Search Console and Google Analytics 4 (GA4). The other nine are Reddit Ads, Snapchat Ads, Apple Ads, ChatGPT Ads, LinkedIn Ads, TikTok Ads, Microsoft Advertising (Bing Ads), Meta Ads (Facebook and Instagram) and Google Ads. The plugin that claims to answer a user's questions from all of them is Opus Growth.